To add an operator instruction partway through a Messages API conversation on Microsoft Foundry with a Claude Fable or Claude Mythos model, versions 5.2, 5.1 and 5 of each family are covered when hosting is on Anthropic. So are Claude Opus 5.6, 5.5, 5 and 4.8, Claude Sonnet 5.6 and 5.5, and Claude Haiku 5.5. Those thirteen models support mid-conversation system messages (`role: "system"` entries in `messages`) on Microsoft Foundry (hosted on Anthropic).